**I'm new to supporting Claude Desktop. How do I tell whether a Windows PC has a good enough OpenSSH, and which copy gets used if there are several?**

Sign in as the user, open a Command Prompt window, and run:

```
ssh -V
```

You want a version that begins with `OpenSSH_for_Windows_` and is 9.4 or later. If something else appears, run `ssh.exe -V` in `%SystemRoot%\System32\OpenSSH`, and after that in `%ProgramFiles%\OpenSSH`. Claude Desktop searches in the same sequence: it takes the first usable client on the `PATH`, then looks in those two folders in that order. These steps assume `sshClientPath` is unset. If you set it, check the program that it names instead.